A local-news site must choose between two prompts for writing headlines with the Claude API. Its test suite runs cleanly and the scoring code looks fine, but the two prompts finish almost level, and the developer is about to pick whichever is a hair ahead.

An eval audit includes a question for this moment: can the eval detect the change being tested? Put another way, it must carry enough signal for the decision resting on it.

Task design checks approach the same concern through the cases. They ask what each case requests, what counts as a correct answer, and whether the set as a whole can distinguish the systems under comparison. Before reading the near tie as a result, the developer should check whether these headline cases could separate the two prompts at all.